In a `search_result_location` citation from the Claude Messages API, the integer `search_result_index` tells you which `search_result` block (a document you supplied for citing) was used. It is 0-based and follows the order in which the blocks appear in the request, across all messages and tool results. User-message results and tool-returned results share a single sequence. If a user message holds two results and a later tool result holds one more, their indices are 0, 1 and 2.